Security posture in claude.ai lets an organization attest to how it stands on a security control, and Anthropic stores the latest such attestation for each control. The stored attestation is divided in two. Its fields hold details such as the control, the value chosen and the time of attesting. Its comment is the written answer saved along with the attestation. That answer responds to a question that the Security posture page can ask at the moment someone attests.